**Q: Kubernetes MCP Server: what tools does it have apart from the kubectl_* and Helm ones?**

There are eight more. Beyond its kubectl-prefixed tools and its three Helm chart tools, the Kubernetes MCP Server in the Claude plugin marketplace lists these:

- `ping`
- `cleanup`
- `explain_resource`
- `list_api_resources`
- `node_management`
- `exec_in_pod`
- `port_forward`
- `stop_port_forward`

Port forwarding appears as a pair, `port_forward` and `stop_port_forward`. The listing names these eight tools without describing their inputs or behavior. Added to the eleven tools that begin with `kubectl_` and the three Helm tools (`install_helm_chart`, `upgrade_helm_chart` and `uninstall_helm_chart`), they bring the server's listed total to 22 tools.